**Q: I'd like Claude to follow some house rules whenever it works with a particular Claude Tag Bundle in Slack. Where do I put them, and how much room do I get?**

Send them in the `instructions` body parameter of the Claude API's beta Update Bundle endpoint, `POST /v1/organizations/claude_tag/bundles/{bundle_id}`. It is an optional string or null holding instructions for Claude, up to 10,000 bytes in UTF-8. The text is added to the instructions of every session that can use the Bundle, which is a named set of access for a Slack channel or workspace.

```json
{"instructions": "Keep replies short and name the repository you looked at."}
```

Null or an empty string clears the instructions. Sessions that start after the change use the new text, and running sessions keep what they started with.